His bot already joins Zoom calls, and a sports-coaching startup's developer now wants the unprocessed video frames of an athlete's camera. He plans to subscribe to the video straight away, but the zoom-meeting-sdk-windows skill says a required step comes before that in the Zoom Meeting SDK for Windows: raw recording must be started first. He asks the meeting service for its recording controller, checks that recording can start, and then starts it.

```cpp
IMeetingRecordingController* recordCtrl = 
    meetingService->GetMeetingRecordingController();

SDKError canStart = recordCtrl->CanStartRawRecording();
if (canStart != SDKERR_SUCCESS) {
    std::cout << "Cannot start recording: " << canStart << std::endl;
    return false;
}

recordCtrl->StartRawRecording();

// Wait for recording to initialize
std::this_thread::sleep_for(std::chrono::milliseconds(500));
```

The skill's example pauses 500 milliseconds so recording can initialize before it creates a renderer and subscribes. Here `meetingService` is the `IMeetingService*` he used to join.